Between turns, a home-renovation planner's backend tidies the conversation it sends to the Messages API: it rewrites old messages and trims long ones. The developer suspects that some of these rewrites spoil Claude's earlier reasoning, but the cleanup code is spread over many files and he cannot tell which edits matter.

Edits to conversation history can invalidate `thinking` blocks, the parts of a conversation that hold Claude's thinking. The `claude-api` skill, an open-source Agent Skill that comes bundled with Claude Code, covers this under preserved thinking migration. The work has three parts: finding the history edits that invalidate `thinking` blocks, measuring them, and fixing them.

He opens the project in an environment where the skill is installed and enters the subcommand:

```text
/claude-api preserved-thinking-migration
```